`.with_raw_response` is the Anthropic Python SDK accessor for raw headers and other response metadata from a Claude API call. Insert it between `client.messages` and `.create(...)`, and pass the usual request arguments. The object that comes back has a `headers` attribute, so a header such as `request-id` can be read with `raw.headers.get("request-id")`.

```python
import anthropic

client = anthropic.Anthropic()
raw = client.messages.with_raw_response.create(
    model="claude-opus-5-6",
    max_tokens=1024,
    messages=[{"role": "user", "content": "Hello"}],
)
print(raw.headers.get("request-id"))
```